Conversation content is one part of what the Claude API receives from a server that you host under self-hosted Claude Managed Agents. Any inference provider gets the conversation so far, with tool inputs and tool results, for each model call. When the provider is the Claude API, which is the default, the call also identifies where it came from through three values: the session's ID, along with the IDs of the agent and the environment that the session uses.